**Interpreting `access_denied` on a callback**

`access_denied` is an `error` value that `auth.claude.com` can place on a Sign in with Claude (beta) callback. It covers two situations: the user declined the request, or the user can't approve it. An app therefore shouldn't read the value as a refusal. The handling is the same for any callback in which `error` is present. The back end goes no further with the sign-in, and the message shown to the user says only that the sign-in didn't complete.